After three days on a crash in her company's training app, Beatriz has run out of ideas. Meetings fail for some staff, none of the usual fixes has helped, and she wants to ask Zoom for help without a long back-and-forth.

The Zoom Meeting SDK troubleshooting guide, included in the partner-built Zoom plugin in Anthropic's `knowledge-work-plugins` repository, sets out four steps for getting support:

1. Collect the SDK logs.
2. Note the SDK version and the platform.
3. Document the steps that reproduce the problem.
4. Contact Zoom Developer Support at https://devsupport.zoom.us/.

Three of the four steps come before any contact is made, so the request arrives with logs, version details and a reproducible case. The guide also lists the Zoom developer forum at https://devforum.zoom.us/ as a resource. Beatriz gathers her material and then writes to Developer Support.